A support agent built on the Claude API might open every ticket by requesting the customer's account and recent orders. Because the application can foresee those requests, it can run both lookups ahead of the first model call and include what they return in the first user turn. This is prefetching. It has two side effects: later calls carry more input tokens, and the model may think on the first call before showing output. Time typical runs and the slowest ones, and add time to first visible output when someone watches for it.